**Q: My back end's JWT carries our Linked billing app's Expected audience. Will the same token also work for calling the Claude API?**

Don't count on it. A back end in Linked billing (a Claude Platform beta) proves its identity in two separate places. Client authentication shows `auth.claude.com`, Anthropic's authorization server, that a request comes from your app; its JWT, the client assertion, carries the **Expected audience** in its `aud` claim. Calls to the Claude API rely on something else: the federation rule of the operator service account, the non-human account that bills your linked customers.

That rule has its own audience. When you leave it blank, it usually differs from the app's **Expected audience**, and your back end then needs two JWTs.